The MCP Infrastructure Working Group, a Model Context Protocol group, assigns decisions about its own work to different levels of authority. Its Leads decide autonomously on meeting logistics, scheduling and the group's priorities. Infrastructure and automation design that falls within scope is settled by Infrastructure WG consensus. Infrastructure maintainers decide on routine maintenance of infrastructure that the Infrastructure WG owns, staying within agreed policy.